Typing strict JSON in a terminal keeps going wrong for the maker of a gardening-advice app: a quotation mark goes missing around a key, and the line has to be retyped. All she wants is a session tied to one agent version.

The `ant` CLI, which calls the Claude API from the command line, is forgiving here. A scalar request field, meaning a single value, maps directly to a flag such as `--title` or `--environment-id`. A structured field takes a relaxed YAML-like syntax in which keys are unquoted and quotes around strings are optional:

```bash
ant beta:sessions create \
  --agent '{type: agent, id: agent_011CYm1BLqPXpQRk5khsSXrs, version: 1}' \
  --environment-id env_01595EKxaaTTGwwY3kyXdtbs \
  --title "CLI docs test session"
```

Strict JSON remains valid in the same `--agent` flag. Sessions are a beta resource, and `beta:` commands send the matching `anthropic-beta` header automatically.